Workload profiling comes first in Claude API cost optimization because most cost levers do not fit any given workload. The worked example in Anthropic's cookbook illustrates this, since most levers there did not earn a place. Its tool schemas were too small for tool search to help. Its loops were too short for context editing or compaction. It had no numeric work to hand to code execution. The levers that came closest on cost each gave back a correct answer.